**Giving Claude streams a four-thread pool in Java, safely**

An application that wants its async Claude streams on a fixed pool of four threads has a choice of scope in the Anthropic Java SDK. For a single stream, write `subscribe(chunk -> IO.println(chunk), executor)`. For the entire client, set the pool while building it.

```java
AnthropicClient client = AnthropicOkHttpClient.builder()
    .fromEnv()
    .streamHandlerExecutor(Executors.newFixedThreadPool(4))
    .build();
```

Each open stream holds one of those threads from start to finish. If the client's `completionExecutor`, which starts async requests and processes responses, used that same bounded pool, a few streams could hold up all remaining async calls. Keep the `streamHandlerExecutor` pool separate from it.